An organization's Claude Code hooks from the Enterprise Admin Console never run in Claude Desktop chats, tasks, or SSH or WSL sessions. Where they do run, on Claude Desktop 19.56994.0 or later, is a Code session on the developer's own computer. If they're missing even there and the computer has Claude Code managed settings, two values are worth checking: `allowManagedHooksOnly` can't be `true`, and the settings need `"parentSettingsBehavior": "merge"`.